**A new conversation that starts with nothing cached**

If the first conversation you open on a newly installed Claude Code version builds its prompt cache from the top, the upgrade is the likely cause. New versions typically ship an updated system prompt or updated tool definitions. Since these come first in the request and prompt caching depends on an exact match of the request's beginning, everything that follows them has to be processed afresh.